**Flashcards: where settings and values live in Claude streaming**

Use these cards to rehearse field locations for streamed Claude Messages API requests and their server-sent events.

**Card 1.** *You want fine-grained streaming of tool parameter values. Where is it turned on?*
On the tools themselves. Enable `eager_input_streaming` individually for every tool that should stream its parameter values this way.

**Card 2.** *Which key of the `thinking` parameter selects adaptive thinking?*
`type`, set to `"adaptive"`.

**Card 3.** *Which key of `thinking` gets you a summary of Claude's reasoning?*
`display`, set to `"summarized"`. Many models omit the summary by default, so a request wanting both behaviors sends `{"type": "adaptive", "display": "summarized"}`.

**Card 4.** *Which event first tells you the message `id` and `model`?*
`message_start`. The message it holds also shows `"type": "message"` and `"role": "assistant"`.

**Card 5.** *Can `message_start` tell you what Claude wrote or why it stopped?*
No. At that point `content` is an empty array, `stop_reason` is `null`, and `stop_sequence` is `null`.

**Card 6.** *In the event below, what is the path to the stop reason?*

```json
{"type":"message_delta","delta":{"stop_reason":"tool_use","stop_sequence":null},"usage":{"output_tokens":89}}
```

It is `stop_reason` inside the `delta` object. The value `tool_use` marks a response that ends in a tool call, and tool calls should run only with that stop reason.

**Card 7.** *In that same event, is the output token count inside `delta`?*
No. `usage` is a top-level field of the event, a sibling of `delta`, and here its `output_tokens` is 89.